**Q: My company has an 800-page financial report, and I want to ask Claude specific questions about it. How do I get the right information to the model without things breaking?**

Retrieval Augmented Generation (RAG) addresses exactly this problem. The answer to your question is somewhere in those 800 pages, and Claude needs access to that content in order to help. Sending all of it risks hitting token limits or degrading performance. With RAG, you split the report into smaller pieces called chunks ahead of time, then extract just the ones that matter for each query and place them in the prompt. Claude receives the relevant sections, such as the Executive Summary or Future Outlook, without being overwhelmed by the full report.